**What happened to the conversation? A lookup table for Claude thinking blocks**

This table is for applications that send thinking blocks back to Claude models with preserved thinking, the feature that determines whether reasoning from an earlier turn can be used again. Find the event, then read across.

| Event | What to expect | What to do |
| --- | --- | --- |
| The Claude API returned `The block is bound to a different conversation` | A thinking block is tied to the `system`, `tools` and messages ahead of it | Look for an edit there, and resend assistant turns exactly as they were returned |
| A router, a server-side fallback or a fallback after a refusal picked another model | The chosen model may be one that doesn't accept system messages | Keep sending the whole conversation |
| Another provider's model answered a turn | It is one more switch that your code didn't make | Keep sending the whole conversation |
| A turn holds a `fallback` block | That turn has its own rule | Apply that rule to decide which blocks to leave out |
| The conversation moved to a new cloud platform or account | It is treated like a model switch | Send the full history |
| Account-bound blocks, such as Claude Haiku 5.5's, arrive from an account that neither produced them nor is linked | The blocks are dropped and unbilled, and the drop doesn't fail the request | Send the full history |
| Blocks come from an account that isn't in good standing | The API can drop them | Expect that reasoning may be absent |
| Claude Code or the Claude Agent SDK gets another organization's conversation | A 403 error is possible | Check which organization the conversation came from |